# How to retire a pilot app and move testers to its successor

A team ran a pilot with a Linked billing app, which let three partner organizations link so that Claude API requests could be billed to them. It now wants to remove the pilot and start with a new app. Linked billing is part of Claude Platform OAuth, in beta, and these steps need the Admin role.

1. **Write to the partners first.** Deletion unlinks all of them, and Anthropic sends them no email about it.
2. **Plan for the cutoff.** After deletion, requests that bill a partner are refused, all OAuth tokens are revoked, and the pilot's client ID is dead. None of this can be reversed.
3. **Clear pending edits.** Open the app's **Settings** tab in the Claude Console and either save or discard unsaved changes.
4. **Delete.** In **Danger zone**, click **Delete app**, then confirm with the second **Delete app**. Alternatively, pick **Delete** from the app's row menu on the OAuth apps page.
5. **Create the successor.** It gets a new client ID and begins in testing, with its own **Test users** list, so add the partners' contacts.
6. **Have each partner link again.** Their links and spend caps don't come across.

Prepare partners for step 6. A spend cap bounds what the app can bill an organization per month, and the approval page names it a monthly spend limit. During testing, review, or a not-approved result it's mandatory, prefilled at $50 USD, and can't exceed $50 USD. Partners won't see **Continue without a limit**, and their Admin and Billing members can't remove the cap, until the new app is live.